A semiconductor distributor's datasheet-search tool runs on Claude Platform with the company's own encryption key attached. A developer exports the key's AWS CloudTrail events, removes the rows from coworkers, and needs a test for what remains.

Under Enterprise Frontier Safeguards (EFS, in beta), every call to a customer-managed key from outside the team should come from one identity: the one named on the setup page for the key's service. In CloudTrail it has two markers:

- `userIdentity.accountId` is `915198916910`
- `userIdentity.principalId` ends in `:anthropic-cmek`

He checks both fields on each leftover row. A row with a different caller goes to the company's Anthropic account team. Anthropic's calls appear once the key takes effect, and the log doesn't hold one per request. The account number for the IAM roles of an Amazon S3 bucket is a different one and doesn't belong in this test.